**Changing the install route without losing data**

An organization that began with an enterprise sideload and later adopts a store listing does not cost its users their stored data. The opposite move is equally safe for what is on the device. Storage is assigned by web address, which the two routes have in common, so Claude for M365 finds the same store whether it arrived through a sideloaded manifest or a listing.